Free and instant: that is how the latest version of a shipping-claims assistant appears in its eval table, with a cost of `$0.00` and a latency of `0.0s`. The developer was trying to cut spending and briefly wonders whether he succeeded beyond all hope.

Under the `/claude-api hillclimb` workflow in the claude-api skill, those values mean a bug in the runner, the program that executes the eval and writes the result rows. Several signs point to a runner bug and not a result: a `$0.00` cost, a `0.0s` latency, `usage` or `latency_s` fields missing from the rows, or a column that didn't move the way the change predicts. Cost is derived from each row's `model` and `usage`, so he opens the round's `results.jsonl` and checks whether those fields are there. The row goes unreported until every column is present, plausible and consistent with the change.